**Which traffic moves when some of it contains PHI?**

*Part of our customer traffic has protected health information (PHI). To offer Enterprise Frontier Safeguards (EFS), do we migrate the PHI traffic somewhere new?*

No, the PHI traffic stays put. Your current organization keeps carrying it and doesn't get EFS. Traffic without PHI goes through a second organization, which is set to **Customer use** and is separate from your internal organization.

Create or link that second organization in the Verification Portal if the portal offers an organization for customer use. If it doesn't, ask your Anthropic account team. Once you've accepted the terms, do the EFS setup and customer onboarding in the second organization.